**Q: Errors started just after the deploy marker on our dashboard, and I'd love to blame the deploy. What should I check about the timing first?**

Two things, according to the `incident-investigate` checklist in Anthropic's claude-tag-oncall plugin. First, confirm that the dashboard, the alert, the deploy tool and the chat are all being read in the same timezone. A one-hour offset manufactures false "just before" correlations.

Second, don't lean on the marker itself. "Deployed at 14:08" may be only when the rollout started, and the last pod may have flipped at 14:20. To place the onset of the problem against a deploy, use per-version traffic share over time, which shows how much traffic each version was serving, rather than the marker.